**Decision guide: which Claude Code alert setup fits your terminal?**

Claude Code's default alert differs by terminal, so start from the one you use. The setting named below, `preferredNotifChannel`, chooses the notification channel and defaults to `"auto"`.

**You use Ghostty or Kitty.** Claude Code sends a desktop notification by default when it detects the terminal.

**You use iTerm2.** The default is also a desktop notification, but iTerm2 hides it until forwarding is on. Under **Settings > Profiles > Terminal**, check **Notification Center Alerts**, then click **Filter Alerts** and enable **Send escape sequence-generated alerts**.

**You reach Claude Code over SSH from one of those three terminals, outside tmux.** Leave `preferredNotifChannel` at `"auto"`. On a version earlier than v2.1.326, set it to `"ghostty"`, `"kitty"` or `"iterm2"` on the machine where Claude Code runs.

**You use Apple Terminal.** Expect silence by default. A bell character goes out only when Claude Code finds "Audible bell" off in your profile; otherwise nothing is sent. With the profile's "Visual bell" or Dock bounce option on, that character shows as a window flash, or as a Dock bounce while Terminal is in the background.

**You use any other terminal.** The default sends nothing. Set `preferredNotifChannel` to `"terminal_bell"` or add a hook.

**You want a sound on macOS in whichever terminal you use.** Add a Notification hook, a command that runs when Claude needs your attention, to `~/.claude/settings.json`:

```json
{
  "hooks": {
    "Notification": [
      {
        "hooks": [{ "type": "command", "command": "afplay /System/Library/Sounds/Glass.aiff" }]
      }
    ]
  }
}
```